**Q:** I edited an agent file in one of the claude-quickstarts self-hosted sandbox demos. If I run `ant apply` again it updates what's there instead of making duplicates, right? And what does `refusing to apply` mean?

**A:** Right. Re-running `ant apply` from the demo's directory after a file edit updates the same Managed Agents resources in place, as a new agent version. Their IDs are recorded in that directory's `claude-lock.json`.

A `refusing to apply` message means that a resource was changed or archived in the Console. The command prints its reason, and the demos' `CLAUDE.md` runbook tells Claude to show that reason to the user before reaching for `--force`.